The "Meeting Details with Event Subscription" use case belongs to the partner-built Zoom plugin for Claude, which is published in the anthropics/knowledge-work-plugins GitHub repository. Its event reference lists six meeting webhook events. Two mark the meeting's lifecycle: `meeting.started` and `meeting.ended`. Two cover attendance: `meeting.participant_joined` and `meeting.participant_left`. The last two cover screen sharing: `meeting.sharing_started` and `meeting.sharing_ended`. For each event, the reference gives the trigger and the key payload fields.